**Allow versus Allow with review**

**Allow** and **Allow with review** are the two approving choices on the Claude Tag prompt for personal connectors, the tools on a user's claude.ai account. **Allow** starts the work in auto mode: Claude uses the connectors as the task requires and checks with the user before posting anything that looks sensitive. **Allow with review** also starts the work, but the user sees and approves every result before it posts to the Slack channel.